**Settings rows don't match chat rows on `organization_id`**

*Same column name in both tables, zero matches. What am I missing?*

The name is shared but the format differs. On Compliance API Activity Feed, chat, and project records, `organization_id` identifies the organization in `org_`-prefixed form, which is the form most other Anthropic APIs use. In the Effective organization settings response, `organization_id` is the bare UUID, the same value as `uuid` from List organizations.

Match the settings response's `organization_id` against `organization_uuid` on the chat rows instead, since both hold the bare UUID. Moving to `organization_uuid` is also the recommended path, because `organization_id` is deprecated on chat and project records.